Sofia runs engineering for a small museum and is tired of pasting exhibit descriptions into chats by hand. She wants Claude to fetch a whole document when given its identifier.

The `read_doc_contents` tool from the Claude Academy example MCP (Model Context Protocol) server shows the pattern. It is written for version 1 of the MCP Python SDK, installed with `"mcp[cli]<2"`:

```python
@mcp.tool(
    name="read_doc_contents",
    description="Read the contents of a document and return it as a string."
)
def read_document(
    doc_id: str = Field(description="Id of the document to read")
):
    if doc_id not in docs:
        raise ValueError(f"Doc with id {doc_id} not found")

    return docs[doc_id]
```

The tool takes a `doc_id` string and looks it up in `docs`, an in-memory dictionary mapping IDs to content. An unknown ID raises a `ValueError`. A valid ID returns the full document content as a string. `mcp` is the `FastMCP` server, and `Field` is imported from `pydantic`.